A print shop's ordering agent prepares large files for press in a background job. With nothing else left to do, Claude has two poor choices: ask the job-status tool over and over, or end its turn with nothing to report.

The Claude API's wait tool supplies a third choice. It's part of async tools, where an application answers a slow custom tool call immediately and sends the result later, on a model that supports the feature. The wait tool lets Claude wait for that result. Declare it in `tools`:

```json
{ "type": "wait_20261101", "name": "wait", "max_wait_seconds": 600 }
```

The `600` doesn't start a timer on the server. The API passes the value of `max_wait_seconds` on to Claude but never enforces it. The print shop's own tool loop has to apply the limit and answer the wait call when the time is up.